An instructor preparing a workshop on agent interfaces wants students to change how charts appear in a chat, and needs to tell them which parts of the sample app are theirs to edit. The sample is the CopilotKit finance assistant quickstart, `managed-agents/copilot-kit-ag-ui` in `anthropics/claude-quickstarts`.

The repository's own code does two things. It wires the `@ag-ui/claude-managed-agents` adapter into a self-hosted CopilotKit runtime, and it renders the visual tools. The app's inline visuals are interactive charts: payoff timelines, growth projections, budget breakdowns and scenario comparisons. The logic that translates between Claude Managed Agents (agents Anthropic runs for you) and AG-UI sits in that upstream npm package, outside the repository's code.

Chart rendering is therefore an exercise students can do within the repository. They can start from `CLAUDE.md`, which maps the interesting code, and use `npm run dev` to serve the runtime on :8787 and the web app on :5173.